"Practice documents" is Part 3 of the cold-start interview in the ip-legal plugin (anthropics/claude-for-legal), estimated at 1-2 minutes and placed ahead of the enforcement and approval questions. It invites the user to paste contents, share file paths or point to Drive links for any of six documents: a portfolio list, brand guidelines, a cease-and-desist template, an enforcement playbook, an OSS (open source software) policy, and the IP clauses in a standard agreement, meaning an in-licensing, out-licensing or assignment template. Users share what they have and skip what they don't.